A frivolous demand letter, or one whose deadline causes no legal prejudice, may not need an answer, but staying silent carries risk: in some contexts, such as account stated, silence can be used against the company. A legal hold remains necessary either way. The `/demand-received` skill in the litigation-legal plugin of Anthropic's claude-for-legal repository names this approach Option D, "ignore + preserve," and directs running `/legal-hold --issue` when no hold exists yet, then logging the demand and moving on.